Vulnerabilities in code that was merged before Claude Security was set up in GitHub Actions, or that slipped past a review, are not what a pull request review targets, because a review searches for flaws in the change under review. Finding them calls for a pass over the entire repository. In the Claude Security plugin for Claude Code, that whole-repository pass is the scheduled scan.